**Q: I allowed `pull_request_review_write` in `toolPolicy` for our managed GitHub server, yet Claude Desktop still prompts, even for a comment-only review. Is my policy broken?**

Your policy is fine, and the prompt is intended. For third-party (3P) deployments, Claude Desktop v4.29.0 (2026-10-27) changed `managedMcpServers` entries with `server: "github"` so that `pull_request_review_write` asks before every call, even when `toolPolicy` allows it. Comment-only reviews and thread resolves are included.

Where no prompt can be shown, the call is refused, so don't count on this tool in a situation where Claude Desktop has no way to ask. `toolPolicy` keeps its power in the other direction: it can still block `pull_request_review_write`.